"People send a question, stare at an empty box for several seconds and assume the app froze," a frontend engineer reports. In Claude Managed Agents, the fix is to request previews by adding `event_deltas[]=...` to the session event stream:

```
GET /v1/sessions/{id}/events/stream
  ?event_deltas[]=agent.message
  &event_deltas[]=agent.thinking
```

The previews are interleaved with the buffered event log. `agent.message` previews carry the reply token by token, and `agent.thinking` previews fire the moment extended thinking starts. Tool calls, results, retries and usage travel on that same stream, so an interface can render the whole turn as it happens. The README of Anthropic's road trip planner quickstart describes the alternative this way: "Without previews the same chat is seconds of blank, then a paragraph."